**Q: Before I add a new Claude feature to an app built on the `AnthropicBedrock` client, how can I tell whether it'll even work there?**

Check the list of unsupported features first. `AnthropicBedrock` reaches Claude through Amazon Bedrock's `bedrock-runtime`, and some features are not supported on that route. The list is at `https://platform.claude.com/docs/en/build-with-claude/claude-on-amazon-bedrock-legacy.md`. That page also gives the model IDs for `bedrock-runtime`, the client in each language, and the two kinds of endpoint that `AnthropicBedrock` can use, global and regional. Don't answer the question from the Claude in Amazon Bedrock page, since that one describes a different route with a different client, `AnthropicBedrockMantle`, and has its own account of feature availability.